# How to launch a container per session from Python (Managed Agents, self-hosted)

In a self-hosted Managed Agents environment, `EnvironmentWorker.run()` does polling and tool execution in one process. These steps replace it with a small Python orchestrator that gives every session a new container.

**1. Poll.** Call `client.beta.environments.work.poller(...)` with the environment ID and environment key. The TypeScript counterpart is `new WorkPoller({client, environmentId, environmentKey, autoStop})`, exported by `@anthropic-ai/sdk/helpers/beta/environments`.

**2. Filter.** Ignore any item whose `work.data.type` is not `"session"`. `handle_item` makes that check on its own, but an orchestrator dispatching containers has to write it.

**3. Inject the variables.** Three IDs and a secret come from the work item, and `ANTHROPIC_BASE_URL` is passed through.

```python
import os
import anthropic

environment_key = os.environ["ANTHROPIC_ENVIRONMENT_KEY"]
client = anthropic.AsyncAnthropic(auth_token=environment_key)


async def orchestrate(start_container) -> None:  # your own launcher
    async for work in client.beta.environments.work.poller(
        environment_id=os.environ["ANTHROPIC_ENVIRONMENT_ID"],
        environment_key=environment_key,
        block_ms=500,
        auto_stop=False,  # the container owns the stop call
    ):
        if work.data.type != "session":
            continue
        env = {
            "ANTHROPIC_SESSION_ID": work.data.id,
            "ANTHROPIC_WORK_ID": work.id,
            "ANTHROPIC_ENVIRONMENT_ID": work.environment_id,
            "ANTHROPIC_WORK_SECRET": work.secret,
        }
        if "ANTHROPIC_BASE_URL" in os.environ:
            env["ANTHROPIC_BASE_URL"] = os.environ["ANTHROPIC_BASE_URL"]
        await start_container(env)
```

**4. Keep the environment key in the orchestrator.** `ANTHROPIC_ENVIRONMENT_KEY` is missing from `env` on purpose, since it opens every session in the environment. The worker in the container needs only the per-session secret, provided it runs `ant` CLI 1.32.0, Python SDK 1.5.0, TypeScript SDK 0.125.0, Go SDK 1.72.0 or a later release.

**5. Set the entrypoint.** The container runs `ant beta:worker run` or `EnvironmentWorker(...).handle_item()`. A session that attaches memory stores needs the second one.